Monthly API credits from a Max, Ultra, or Team plan go to exactly one Claude Console organization. They can't be divided among several organizations. Since the linked organization receives the entire credit for the Claude Platform and you can't change the link yourself, pick the organization you plan to build in. Changing it later requires contacting support.